A Python developer generates slide decks for colleagues who open them on different computers, and she needs Anthropic's orange to be the exact orange each time. She wants to know how the company's own styling instructions set colors. The brand-guidelines skill in the GitHub repository anthropics/skills, which applies Anthropic's brand colors and typography, uses RGB color values (a color given as amounts of red, green and blue) and applies them through python-pptx's `RGBColor` class. The skill gives two reasons: RGB values allow precise brand matching, and the approach maintains color fidelity across different systems. To follow the same method, the developer takes a brand value such as Orange `#d97757` or Dark `#141413` and sets it as an RGB value with `RGBColor`.